**Good news, our SEP passed its vote with time to spare! So we're in the upcoming MCP spec release?**

Not yet, because acceptance alone does not meet the cutoff. Under SEP-3398 (accepted 2026-10-14), the deadline is soft freeze, which falls 2.5 months before a Model Context Protocol specification release. By then, every SEP in that release must have Final status and its changes must be merged.

The merged work includes:

- the specification text
- applicable schema changes
- the changelog entry
- a completed reference implementation
- any conformance tests that SEP-2484 requires

All applicable requirements, conformance tests among them, have to be met before merging. An accepted SEP that isn't finalized in time is tracked for a later release.